Once the company's side is known, the vendor-agreement-review skill (commercial-legal plugin, anthropics/claude-for-legal) has Claude read the matching part of the config, either `### Sales-side playbook` or `### Purchasing-side playbook`, and state in the output which side was applied. If the matching side is marked `[Not configured]`, Claude is to stop and tell the user that the review cannot proceed until they run:

```
/commercial-legal:cold-start-interview --side <side>
```